SEP-2243 (created 2026-02-04) leaves MCP resources and prompts outside `x-mcp-header`, its mechanism for mirroring parameters into custom HTTP headers on Streamable HTTP. A `resources/read` request takes only a `uri`, which the standard `Mcp-Name` header already exposes. `prompts/get` defines arguments as a simple `{name, description, required}` array without JSON Schema extensibility. Covering these primitives would mean adding `inputSchema`-style definitions to them, a larger specification change that the SEP notes only as a potential future extension. The SEP is Final, so the current specification is the place to confirm present behavior.